**Confirming Anthropic has the right signing keys**

When a JWT's claims look correct but Claude Platform's Workload Identity Federation still denies it, the issuer's public keys are the next suspect. Keys registered directly (`inline` mode) go stale if the signing key rotated afterward. Keys at a configured address (`explicit_url` mode) are tested by fetching that URL. In `discovery` mode, `<jwks.discovery_base or issuer_url>/.well-known/openid-configuration` must load over public HTTPS on port 443, and its `jwks_uri` must resolve. Together these tests make up the JWKS (public key set) reachability check.